A game studio uses Claude to draft dialogue for side characters. On the Claude API, calls to `claude-fable-5-2` succeed from the writers' workspace, yet identical code fails from a second workspace that was configured with different data retention settings.

Retention is the thing to check. Claude Fable 5.2 and Claude Mythos 5.2 are designated Covered Models, and both require 30-day data retention. On the Claude API, a request fails when it comes from an organization or workspace that lacks 30-day retention.

The fix lies in configuration: the second workspace needs 30-day retention, or the requests need to come from a workspace that has it. Falling back one version won't avoid the rule, because Claude Fable 5.1 and Claude Mythos 5.1 carry the same requirement. Retention details are specific to each platform, so a deployment outside the Claude API needs its own check.